Keenable is a plugin listed in the Claude marketplace on claude.com. According to its listing, it gives Claude web search and clean page extraction, both delivered through Keenable's hosted MCP server (MCP is the Model Context Protocol, the means by which the plugin connects Claude to the service). Alongside that server connection, the plugin ships skills for two kinds of work: everyday web research, and research that draws on multiple sources and cites them.